**Listing my Message Batches in Go**

*New to the Claude API here. I've created a few batches over the week and didn't save their IDs. Can I loop over them in Go without writing my own pagination?*

Yes. The Claude Go SDK provides `ListAutoPaging` for Message Batches (the asynchronous way to submit many Messages API requests together). It returns an iterator that handles the paging for you. Advance it with `Next()` and read each batch with `Current()`:

```go
iter := client.Messages.Batches.ListAutoPaging(ctx, anthropic.MessageBatchListParams{Limit: anthropic.Int(20)})
for iter.Next() {
    fmt.Println(iter.Current().ID)
}
if err := iter.Err(); err != nil {
    log.Fatal(err)
}
```

The loop prints the ID of each batch it visits. With an ID recovered, you can pass it to `client.Messages.Batches.Get` along with `anthropic.MessageBatchGetParams{}` to see the batch's processing status.